# How `analyze_multiome` Runs a MultiVI Analysis

Multiome data holds RNA-seq and ATAC-seq measurements taken from the same cells, and MultiVI is a deep generative model that learns one joint latent representation from both. The scvi-tools skill in the bio-research plugin, part of the anthropics/knowledge-work-plugins repository on GitHub, includes a MultiVI reference that wraps the whole workflow in a single function:

```python
def analyze_multiome(
    adata_rna,
    adata_atac,
    batch_key=None,
    n_top_genes=4000,
    n_top_peaks=50000,
    n_latent=20,
    max_epochs=300
):
```

Its inputs are two AnnData objects, one with RNA counts and one with ATAC peaks. The first action aligns them, keeping only cells found in both:

```python
common_cells = adata_rna.obs_names.intersection(adata_atac.obs_names)
adata_rna = adata_rna[common_cells].copy()
adata_atac = adata_atac[common_cells].copy()
```

Each modality is then reduced. On the RNA side, `sc.pp.filter_genes(adata_rna, min_cells=3)` filters genes, the counts are saved in `layers["counts"]`, and the data is subset to highly variable genes, 4,000 of them by default. On the ATAC side, `sc.pp.filter_genes(adata_atac, min_cells=10)` filters peaks, values are binarized with `(adata_atac.X > 0).astype(np.float32)`, and the matrix is cut to the peaks with the greatest summed accessibility across cells, ranked with `np.argsort`. That cut happens only when the peak count exceeds `n_top_peaks`, which defaults to 50,000. The binary matrix is also stored in `layers["counts"]`.

Both objects next go into a MuData container, which is registered with MultiVI and used for training with early stopping:

```python
mdata = md.MuData({"rna": adata_rna, "atac": adata_atac})

scvi.model.MULTIVI.setup_mudata(
    mdata,
    rna_layer="counts",
    atac_layer="counts",
    batch_key=batch_key,
    modalities={"rna_layer": "rna", "batch_key": "rna", "atac_layer": "atac"}
)

model = scvi.model.MULTIVI(mdata, n_latent=n_latent)
model.train(max_epochs=max_epochs, early_stopping=True)
```

The function ends with `return mdata, model`, so the caller receives the MuData object carrying the joint representation along with the trained model.